# How to read MCP logs from Claude Desktop

When a local Model Context Protocol (MCP) server misbehaves in Claude Desktop, the app's log files record what happened. This procedure finds them, picks the right one and displays it.

**1. Locate the folder.** On macOS, MCP-related logging goes to `~/Library/Logs/Claude`. Windows uses `%APPDATA%\Claude\logs`, and Linux uses `~/.config/Claude/logs`.

**2. Choose the file.** Two kinds of file live there. `mcp.log` holds general logging about MCP connections and connection failures, which makes it the file to open when a server will not connect. Files that follow the pattern `mcp-server-SERVERNAME.log` capture whatever the named server wrote to stderr, its standard error stream.

**3. Display the logs.** The wildcard `mcp*.log` matches both kinds of file.

macOS:

```bash
tail -n 20 -f ~/Library/Logs/Claude/mcp*.log
```

Linux:

```bash
tail -n 20 -f ~/.config/Claude/logs/mcp*.log
```

Windows (PowerShell):

```powershell
type "$env:AppData\Claude\logs\mcp*.log"
```

The two `tail` commands list recent entries and then keep following new ones as they are written. The Windows command behaves differently: it shows recent logs only and does not follow along, so seeing later entries means running it again.

**4. Interpret what you see.** Output in a per-server file is not proof of a fault. Stdio servers may send all of their logging to stderr, so an `mcp-server-SERVERNAME.log` file is not limited to errors. Read the content of each line before treating it as the cause of a problem.